A bookkeeper at a small architecture firm is closing the quarter and finds several different documents from Anthropic in the accounts inbox. She wants to file each one under the right heading.

The firm bought its Claude Team plan directly on the web, so every document belongs to one of four types. A subscription invoice arrives at the start of each billing cycle and covers the seats on the plan. A seat change invoice is issued when an owner adds members or upgrades seats partway through a cycle. A usage credit receipt records a purchase of usage credits, which is charged separately from the subscription and occurs only if the organization has enabled them. A credit note appears when Anthropic refunds part of an invoice that was already issued, and it references that original invoice. Four folders with those names cover the firm's Team plan paperwork.